Ingrid manages deployment for a fleet of PHP workers that call Claude. She was tired of copying a key to each environment and wanted the workers to sign in with the identity that they already have.

Workload Identity Federation is the option to use. The Anthropic PHP SDK added it in version 0.18.0 (2026-05-04), along with two other authentication features, interactive OAuth and auth profiles. That release also added MCP (Model Context Protocol) tool helpers and support for setting headers through environment variables.

Ingrid's workers belong to different workspaces, which points to the next release. Version 0.19.0, published a day later on 2026-05-05, allowed the client to target a workspace for the OIDC federation token exchange. She needs 0.18.0 for federation and 0.19.0 or later to choose the workspace.